When inspecting your own certificate authority (CA) certificate for a Claude Enterprise MCP tunnel, look first for the value `CA:TRUE` with a critical marking, which belongs in `BasicConstraints`. Having `CA:TRUE` without the critical marking isn't sufficient. Next find `keyCertSign` among the values in `KeyUsage`. Finally, confirm that the certificate carries a `SubjectKeyIdentifier` extension.